Marguerite leads a small engineering team, and one developer argues that writing help text for a simple tool is wasted effort because the model will figure it out. She wants a measured example to put on the table.

The sample run in the Claude Cookbook "Tool evaluation" notebook, published September 10, 2025, tested such a tool. A Python calculator was given to `claude-sonnet-4-6` with an empty `description` on both the tool and its `expression` parameter. Over 8 tasks, the run scored 7/8 (87.5%) accuracy. Tasks took 22.73s on average, the agent made 7.75 tool calls per task on average, and the total reached 62 calls.

The agent got most answers right, yet it needed close to eight calls per task. Marguerite can have the team run its own tool through the notebook and read the call counts alongside accuracy.